Analysts at a sports-data firm complained that Claude's work in progress vanished shortly after an admin tool reported success. The tool had only adjusted how Claude behaves around Slack guests.

The cause is a side effect of `guest_policy` in the Claude Tag API, which is in beta for Claude Enterprise organizations only. Changing this policy on a channel can end that channel's running sessions, and this holds even when Set Up Slack Channel makes the change. The sessions end in the background, and the response comes back without waiting for them.

Moving the change to the workspace alters the timing. No session ends right away, but in a channel that inherits the policy, a session can end when it next receives a message. The developer can add a warning to both screens of the tool, so admins pick a moment when nobody depends on a running session.